### Is `fallbacks` a set-once option for a conversation?

*I pass it on the opening message and drop it afterward to keep follow-up payloads tidy. Fine?*

No, include it every time. For server-side fallback, the Messages API beta that retries refusals on another model, later requests in the conversation should keep both the beta and the `fallbacks` field. A small Python helper makes that hard to forget:

```python
client = anthropic.Anthropic()

def send(messages):
    return client.beta.messages.create(
        model="claude-opus-5-6",
        max_tokens=1024,
        fallbacks="default",
        messages=messages,
        betas=["server-side-fallback-2026-07-01"],
    )
```

Route turn one and turn twenty through the same function. When you add earlier assistant turns to `messages`, leave any `fallback` block in place. After a fallback, sticky routing can send later requests in that conversation straight to the fallback model for about 1 hour.